**Tight budget, research agent. Which tested Claude setting cost least, and did it hold up?**

**Answer:** Claude Sonnet 5.5 at `high` effort was the cheapest setting in Anthropic's November 3, 2026 DeepResearch Bench II runs: $1.11 USD per task over all 50 tasks, and $1.13 USD on the 44 that every setting answered and the judge fully graded. Those costs cover model tokens at list prices.

Its score was steady as well: 57.2% on the 44 tasks and 56.8% on all 50, where refused or stopped attempts count as 0. Sonnet 5.5 answered the four biology tasks in every run. One of its attempts, on another task, was stopped by a safety check that Anthropic adds to its own evaluations.